# Questions and answers: reading Claude apps gateway request errors

**The log says `all upstreams failed`. Is the provider down?**
It may not be. An upstream is a provider the Claude apps gateway sends model requests to, and two conditions produce this message for other reasons.

**What is the load-related cause?**
At peak, a replica can have more requests open than it sends upstream at once, and the surplus waits inside the gateway. Responses start slowly, seem to hang, or end in a 502 while the upstream is healthy. A warning containing `client requests are open` confirms it. Run more replicas, or raise the limit on concurrent upstream requests for each one.

**What is the upgrade-related cause?**
From v2.1.354, the gateway opens TLS connections with a P-384 key exchange where it previously used X25519. If an upstream or proxy closes or ignores them, requests fail or hang, for example after `ECONNRESET: The socket connection was closed unexpectedly` or `EPROTO: The TLS handshake failed`. Add this to the gateway's environment variables to return to X25519:

```bash
CLAUDE_GATEWAY_KEY_EXCHANGES=X25519MLKEM768:X25519:P-256:P-384:MLKEM1024
```

**What does a `400` beginning with a path such as `tools.0.model:` mean?**
The gateway itself refused the model or value in that request field. The rest of the message says what to change:

| Message contains | Change |
| - | - |
| `is not in your role's availableModels allowlist` | That list in the `managed` policy that sets the developer's list |
| `is blocked by your role's deniedModels denylist` | That list in every policy that applies |
| `is not in the operator's model allowlist` | `models` |
| `refused by this gateway:` | The request field at that path, fixed by the developer |